Staring at a decoded Google token full of fields, the developer of a board-game rules explainer on Cloud Functions isn't sure which ones deserve attention before the first attempt to sign in to the Claude API.

For Workload Identity Federation (WIF), three claims should be confirmed before the identity token is exchanged at `POST /v1/oauth/token`:

| Claim | Expected value |
|---|---|
| `iss` | `https://accounts.google.com` |
| `aud` | `https://api.anthropic.com` |
| `email` | the address set in the federation rule |

The federation rule is the Anthropic-side resource that matches token claims. If it lists `inference-worker@my-project.iam.gserviceaccount.com`, the token's `email` has to be exactly that address. Should `email` be absent altogether, the developer requests the token from the metadata server with `format=full`. With all three confirmed, the exchange is next; success returns an `access_token` starting with `sk-ant-oat01-`.